**Top-level shape of the `/v1/models` response? Is it a bare array?**

It's an object. The Claude API's List Models endpoint (`GET /v1/models`) returns four top-level fields:

- `data`: the array of model objects
- `first_id`: a string or null, the ID at the start of `data`
- `has_more`: a boolean
- `last_id`: a string or null, the ID at the end of `data`

With the model entries removed and placeholder IDs, it looks like this:

```json
{
  "data": [],
  "first_id": "first_id",
  "has_more": true,
  "last_id": "last_id"
}
```

Iterate over `data` to read the models themselves. The other three fields exist for pagination.